PowerPoint (By Anthropic), the Claude marketplace extension that lets Claude control Microsoft PowerPoint on macOS, provides 11 tools. In the order that the marketplace listing gives them, they are `create_presentation`, `open_presentation`, `add_slide`, `get_slide_content`, `set_slide_title`, `add_text_to_slide`, `insert_image`, `delete_slide`, `save_presentation`, `close_presentation` and `export_pdf`. The extension controls PowerPoint through macOS AppleScript automation and needs the user's explicit permission first.